Downgrading Anthropic Sandbox Runtime (srt) on Windows without cleanup would let any sandboxed command write to project directories. The newer release keeps write grants on them between sessions; an older release's install is unaware of those grants and leaves them in place under a different token. To see which directories remain granted, read `persistent_grants.roots` in the output of `srt-win user status`. Before installing the older release, clear the grants in one of two ways: have every user who ran sandboxed sessions run `srt-win acl forget --all`, or use the newer release to run `windows-uninstall`.